# Worked Example: Smoke-Testing a Clocked Claude Agent Team

Before adding real tools to the Claude Cookbook's latency multi-agent notebook (Python, default model `claude-fable-5-1`), one short run confirms that the shared team clock reaches every agent. The test question asks the lead agent to spawn one helper for each of four sorting algorithms and merge their reports into a table.

```python
result = await run_team(QUESTION, latency_pressure=True)
# result = await run_team(QUESTION, latency_budget_seconds=60)
print_summary(result)
show_first_prompts(result)
show_clock_lines(result)
show_timeline(result)
```

The first line runs the latency pressure arm. The commented line runs the budget arm instead, with a 60-second budget. The four functions then read back, in order, the answer, what the agents were told, the clock lines each agent saw, and the timeline of events.

In the output published on September 18, 2026, the answer arrived after 9s. `show_first_prompts` showed that the first messages to the lead and to `helper1` both ended with the pressure sentence, `TIME_MATTERS`: "Time matters here: do not spend time that can be avoided, and the earlier a correct result is obtained, the better." Under pressure, the notebook appends it to the lead's task prompt and to every helper's brief.

`show_clock_lines` printed this:

```
lead     [elapsed 0s] -> [elapsed 4s] -> [elapsed 5s] -> [elapsed 6s]
helper1  [elapsed 4s]
helper2  [elapsed 4s]
helper3  [elapsed 4s]
helper4  [elapsed 4s]
```

The timeline recorded the spawn at 4s, which matched each helper's opening line. Helpers therefore inherited the team's elapsed time instead of counting from `0s`. This run is a wiring check, not an example task.